**Q: Finance asks me every month what we spent on the Claude API, and I'm tired of assembling it by hand. Can I pull those numbers with a script?**

You can, through the Admin API. It gives programmatic access to your Claude API usage and cost data. Anthropic's recipe "Usage & cost Admin API cookbook", dated August 2025, shows how to access that data and how to analyze it. It lives in the Claude Cookbook at platform.claude.com/cookbook, in the Observability category. Since the recipe covers usage as well as cost, it's a fitting starting point for the monthly report that your finance team wants.